**`W3CTraceContextPropagator` on the OpenTelemetry builder (Anthropic Java SDK)**

`W3CTraceContextPropagator` is the propagator used when setting up OpenTelemetry tracing of Anthropic Java SDK calls. A propagator writes trace context into request headers. It is wrapped in `ContextPropagators.create(...)` and passed to `setPropagators(...)` on `OpenTelemetrySdk.builder()`. The line is written out explicitly because OpenTelemetry for Java, when built in code, registers no propagator of its own.

```java
OpenTelemetrySdk.builder()
    .setTracerProvider(tracerProvider)
    .setPropagators(ContextPropagators.create(W3CTraceContextPropagator.getInstance()))
    .buildAndRegisterGlobal();
```